**Memory store availability by platform and environment type**

A memory store is a resource attached to a Claude Managed Agents (beta) session, and two platforms withhold it from self-hosted environments:

- Claude Platform on AWS: the attachment is rejected at session create.
- Claude Models on Google Cloud (Anthropic managed): memory stores aren't supported for those sessions.

The limit concerns only `self_hosted` environments, where tools execute on your infrastructure. On both platforms, `cloud` environments attach memory stores as usual.